Which model IDs can an application use when it wants Claude to summarize a conversation on command? From the 4.x versions, `claude-opus-4-6`, `claude-opus-4-7`, `claude-opus-4-8` and `claude-sonnet-4-6` qualify. So do `claude-opus-5`, `claude-opus-5-5`, `claude-opus-5-6`, `claude-sonnet-5`, `claude-sonnet-5-5`, `claude-sonnet-5-6` and `claude-haiku-5-5`. The rest are `claude-fable-5`, `claude-fable-5-1`, `claude-fable-5-2`, `claude-mythos-5`, `claude-mythos-5-1`, `claude-mythos-5-2` and `claude-mythos-preview`. Together they form the supported list for on-demand compaction, a Claude Platform beta that uses the `compact-2026-09-04` header.